Oren runs an agent that drives a web browser to collect supplier quotes. After each click, he needs to tell Claude which tabs are open, which one is in front, and whether a new tab or a download appeared.

The Claude Messages API provides a `browser_state` block for `tool_result` content. It reports the caller's browser state after a browser toolset member call: the full inventory of open tabs, the active tab, and side effects such as tabs opened and download state changes, given in optional `state_changes`.

```json
{
  "type": "browser_state",
  "tabs": [
    {"tab_id": "t1", "title": "Suppliers", "url": "https://example.com"},
    {"tab_id": "t2", "title": "Quote", "url": "https://example.com/quote", "active": true}
  ],
  "state_changes": [{"type": "tab_opened", "tab_id": "t2"}]
}
```

Oren may include at most one per `tool_result`, and only on a non-error result answering a browser toolset member `tool_use`. With nothing to report, he omits `state_changes` rather than sending an empty list.